A release pipeline's new build of a plugin cannot be rescanned with the retry that claude.ai sometimes offers, since that retry reaches only the waiting version, or the served version if nothing is waiting. Polling the build does not help either, because reads start no scan. Where the plugin is organization-owned and its marketplace is `manual`, uploading identical files as another version yields a separate scan. With both options closed, support is the remaining path, as the Claude Plugins API includes no rescan request.